**Q: I'm checking a draft deck against the Pitch Agent's conventions and can't tell if my headings are too big. What point sizes does it suggest for titles, headings and regular text?**

The font size guidelines in `formatting-standards.md`, which belongs to the Pitch Agent's pitch-deck skill in Anthropic's anthropics/financial-services repository, give a range and a style for each element. A slide title is typically 40-48 pt and bold. A subtitle or definition is 18-22 pt, also bold. Section headers are 14-16 pt in regular style, and body text and bullets are 12-14 pt regular. The file presents these as typical ranges, to be adjusted based on the specifications of the template in use.